**Q: I keep piling headers onto my curl call. How many does Anthropic's example actually send when counting Claude tokens on Google Cloud, Google managed?**

It sends two. The Google Cloud (Google managed) example for the Token Count API (beta Messages API), which counts the tokens in a Message without creating it, sets a content type and an authorization token:

```bash
-H 'Content-Type: application/json' \
-H "Authorization: Bearer $(gcloud auth application-default print-access-token)"
```

`Content-Type: application/json` marks the body as JSON, and the `Authorization` header carries a bearer token printed by the gcloud CLI. You won't find an `anthropic-version` header in this example, because the version travels in the body as `"anthropic_version": "2026-10-21"`. The project ID sits in the URL, through `$ANTHROPIC_VERTEX_PROJECT_ID`.